Curators at a natural-history museum need a small web tool for tracking specimen loans, and everyone who will use it already belongs to the museum's Claude Console organization. The developer had planned to open the login to everyone and then filter strangers out in her own code.

The OAuth app can do that filtering itself. With Sign in with Claude, which is in beta, each app has an audience setting named **Who can link** on its **Settings** tab in the Claude Console. She selects her organization there and saves. No Anthropic review takes place, and the status reads **Active**. In this case **Active** doesn't mean public: only members of that Console organization can sign in.

One caution applies. If the museum later opens the app to other people, members can lose the ability to sign in until Anthropic approves it.